**How often does the MCP Security Interest Group meet, and how long should I block out?**

Set aside 45 minutes once a month. The Security Interest Group of the Model Context Protocol (MCP) community holds a monthly forum call of that length. The call has two purposes. One is triage and routing of the topics on the published agenda, which means vetting each security topic and handing it to the group that owns it. The other is scoping proposals for Working Groups. Between calls, discussion continues asynchronously in the `#security-ig` channel on the MCP Contributors Discord, where the agenda for each call is also assembled.